**Quick way to sanity-check my JWT for Zoom Windows Meeting SDK auth?**

Print its length and its first 30 characters. That is the first troubleshooting step in the Windows Meeting SDK authentication guide of the Zoom plugin, a partner-built plugin in Anthropic's knowledge-work-plugins repository. With the JWT (JSON Web Token) held in `jwt_token`, the guide uses:

```cpp
std::cout << "JWT length: " << jwt_token.length() << std::endl;
std::cout << "JWT preview: " << jwt_token.substr(0, 30) << "..." << std::endl;
```

The guide's sample expected output looks like this:

```
JWT length: 358
JWT preview: eyJhbGciOiJIUzI1NiIsInR5cCI...
```

The sample token begins with `eyJ`, the same prefix that the guide's `ValidateJWT` helper function tests for before a token is used. Compare the preview of your own token with that start.